When the contractor team at a media company was disbanded, Dmitri deleted its group. Later he noticed that the group's Claude Code configuration still held a place near the top of the ranking. He worried that it might still be applied to someone.

It is not. In the Claude Code Managed Settings API, a beta for Claude Enterprise organizations only, the settings of a deleted RBAC (role-based access control) Group stay in `rbac_group_order`, the ordering of groups' settings, but they match no member. The entry keeps its slot while applying to nobody.

Dmitri can confirm the state with `GET /v1/organizations/claude_code/managed_settings/rbac_groups`, which lists groups with managed settings highest precedence first and includes deleted groups that still have settings. The contractor group appears there with an `rbac_group_status` whose `type` is `deleted`.